Choosing the **Legacy ZDR** card (Legacy Zero Data Retention), where a workspace's Data retention page in the Claude Console lists it, removes that workspace from Enterprise Frontier Safeguards (EFS, in beta). Consider the way back before you save. On Claude Models on Google Cloud (Anthropic managed), you use EFS again after this choice by creating a new workspace on the **Enterprise Frontier Safeguards** card.